A dental practice manager has a receptionist with limited rights in the practice's billing system. The receptionist wants to use Claude for lookups, and the manager asks whether connecting it would let her reach things her account normally can't.

BillingMart's listing for its MCP server in the Claude marketplace answers that. Users connect through OAuth, an authorization sign-in, with scoped permissions, so the connection is granted a defined set of permissions. Each tool then operates within the connected user's existing access rights. When the receptionist connects, BillingMart's tools work inside the rights she already has in BillingMart. If the manager connects with her own account, the tools work inside the manager's rights instead. What the tools can reach depends on who is connected.